A single Claude model traces a curve of score against spend as its effort level changes, and outperforming one point on that curve is not enough to justify a second model. The bar is the whole curve. Using your own tasks, test what the same model does with less effort and what the next model down does unassisted, then compare. A multimodel pairing, whether advisor or orchestrator, should be built on the Claude Platform only if it clears that bar.